**`WorkloadIdentityCredentials` goes to `credentials=`**

`WorkloadIdentityCredentials` is the Anthropic Python SDK class that lets a client authenticate to the Claude API through Workload Identity Federation. For Okta, `identity_token_provider` receives the token-fetching function itself, without parentheses.

```python
import os
import anthropic
from anthropic import WorkloadIdentityCredentials

client = anthropic.Anthropic(
    credentials=WorkloadIdentityCredentials(
        identity_token_provider=fetch_okta_token,
        federation_rule_id=os.environ["ANTHROPIC_FEDERATION_RULE_ID"],
        organization_id=os.environ["ANTHROPIC_ORGANIZATION_ID"],
        service_account_id=os.environ["ANTHROPIC_SERVICE_ACCOUNT_ID"],
        workspace_id=os.environ.get("ANTHROPIC_WORKSPACE_ID"),
    ),
)
```

`fetch_okta_token` is a no-argument function that returns an Okta access token. After construction, `client.messages.create(...)` is used normally.